**Every request billed to one linked customer gets refused. They buy Claude via Azure. Related?**

It is. Linked billing, the Claude Platform OAuth beta that lets a customer's Claude organization pay for your app's Claude API requests, can't charge an organization that is billed through a cloud marketplace. That covers Azure, AWS, and Google Cloud.

The refusal can come at either of two moments: when the organization tries to link, or on each request that you bill to it afterward. A completed link therefore doesn't show that such an organization can be billed. A refused request is never charged to you automatically. You can resend it as one that you pay for, unless Anthropic has limited your organization to billing customers.